**Our plugin marketplace lives on GitLab. I passed `gitlab.example.com/group/project` to Claude Code and got `'<source>' is not a valid GitHub owner/repo shorthand`. Does that mean only GitHub is supported?**

Other hosts are fine; only the shorthand is restricted. The `owner/repo` form is GitHub-only and must follow GitHub's naming rules, so a hostname or an extra path segment makes Claude Code refuse it. Even `github.com/owner/repo` fails for that reason. Choose the form that matches where the marketplace is hosted:

* **A repository on any host**: pass the full clone URL.
* **A hosted `marketplace.json`**: pass its `https://` URL.
* **A local checkout**: pass `./path` or an absolute path.

For your GitLab project, give the full clone URL to `/plugin marketplace add`.